**Q: How does custom-connector locate the plant's profile before it starts?**

The `custom-connector` skill in the Claude for Manufacturing plugin first finds the plant setup by running a shared script. It runs the command from the task's own folder and never uses `cd` to move into the plugin:

```
python3 -I <this skill's folder>/../../shared/scripts/plant_setup.py find
```

After that it does the script's `setup_page_first` step. It then reads the profile at `profile_path` and any rate at `rates_path`, following `../../shared/replies.md`.